**Why do `event_start` and `event_delta` appear while I stream a Claude Managed Agents session but never when I list its events afterwards?**

They are live-preview events, and they exist only on the stream (`GET /v1/sessions/{id}/events/stream`). They preview another event, and the only `id` they carry is the `id` of the event being previewed.

Persisted events are a different category. Every one of them includes `id`, `type` and `processed_at`, the last being an ISO 8601 timestamp set when the event finishes processing. Code that consumes the stream should not expect that full set of fields on `event_start` or `event_delta`, and it can use their `id` to connect a preview to the event it belongs to.